If a plugin you installed on your computer doesn't show up in a cloud session in Claude Desktop's Code tab, check how it was installed: plugins at user scope or local scope on your machine don't reach cloud sessions. If the session is a WSL session, no plugin is available there. User and local are two of the three scopes a Claude Code plugin can have; the third ties the plugin to a specific project.